**Q: Which numbers does the metrics-review skill file under engagement, and which under retention?**

Anthropic's product-management plugin splits them by question in the L1 (health indicator) level of its metrics-review skill. Engagement asks whether active users are getting value: daily, weekly and monthly active users (DAU/WAU/MAU), the DAU/MAU ratio or stickiness (the fraction of monthly users who come back daily), core action frequency, session depth and feature adoption. Retention asks whether users come back: D1, D7 and D30 retention (the percentage returning after 1, 7 and 30 days), cohort retention curves, churn rate (the percentage of users or revenue lost per period) and resurrection rate (the percentage of churned users who come back).